**People keep mentioning "bootstrap" config for Claude Desktop. Which MDM keys point the app at it, and when did they show up?**

Bootstrap is Claude Desktop's remote configuration, written in the same JSON shape as a local-file configuration. Three MDM keys for it, named for plist or registry deployment, were added together in v1.10628.0 on 2026-06-02:

- `bootstrapEnabled` is a boolean that says whether to use the bootstrap config.
- `bootstrapUrl` is a string holding the bootstrap config URL.
- `bootstrapOidc` is an object holding the bootstrap OIDC parameters.

Keep `bootstrapOidc` apart from `inferenceVertexWorkforceOidc`, which arrived in the same release but describes the OIDC identity provider for Vertex Workforce Identity.